**Which switch governs web fetch, web search and MCP?**

An admin who has just disabled images and PDFs by URL and also wants to adjust web fetch needs a different control. Web fetch has a setting of its own, as do web search and the MCP connector, and none of them is the **Allow images and PDFs by URL** toggle that covers `url` media sources. All four are found in the same place: the Claude Console's **Capabilities** page.